Sofia has assembled the data for a video session token in her real estate firm's backend, where agents will host virtual viewings. What remains is signing it and handing it back to the browser.

The Zoom plugin for Claude shows this in its example endpoint for the Zoom Video SDK UI Toolkit, `api/zoom-token/route.ts`. It imports `KJUR` from the `jsrsasign` library, signs the JWT payload with HS256, and returns JSON:

```typescript
import { KJUR } from 'jsrsasign';

const token = KJUR.jws.JWS.sign(
  'HS256',
  JSON.stringify({ alg: 'HS256', typ: 'JWT' }),
  JSON.stringify(payload),
  process.env.ZOOM_VIDEO_SDK_SECRET
);

return Response.json({ signature: token });
```

The four arguments to `KJUR.jws.JWS.sign` are the algorithm, the stringified header, the stringified payload and the key. That key comes from `process.env.ZOOM_VIDEO_SDK_SECRET` on the server, since the Video SDK Secret must never be exposed. Sofia's frontend reads the token from the response's `signature` field.